# Troubleshooting: the wrong copy of an MCP App widget is live in Claude

This entry applies to MCP App widgets in Claude that use a `BroadcastChannel` election, in which each iframe broadcasts an election key and disables itself (sets `superseded`) on hearing from a younger sibling. It assumes the delayed-key fallback, where the widget uses `Date.now()` if the server's key has not arrived in the `toolresult` event by a timeout. Code is TypeScript.

## Symptom: an old copy wins the election

**Likely cause.** That copy fell back to a client timestamp, and your comparison weighed it against its siblings' server keys. A server `createdAt` records when the tool was called, possibly hours earlier, so such a value is always below a fresh `Date.now()`. The instance that fell back looks newest no matter its real age.

**Fix.** Record each key's origin and refuse cross-origin comparisons. Declare the tag, defaulting to the client:

```ts
type KeySource = "server" | "client";
let keySource: KeySource = "client";
```

Then open `isYounger`, the function that decides whether a peer is newer, with this line, ahead of the checks on `orderKey`, `seq` and instance ID:

```ts
if ((other.keySource === "server") !== (keySource === "server")) return false;
```

## Symptom: states stay wrong after the real key arrives

**Likely cause.** The `toolresult` event came after the timeout and the widget kept running on its fallback value.

**Fix.** When the late server key arrives, do three things:

1. Adopt it in place of the client value.
2. Recompute `superseded` against the peers already recorded.
3. Announce again, so sibling instances revise what they know about this one.

An instance that was greyed out may switch back to live at step 2. That outcome is expected.